**`CLAUDE_STREAM_IDLE_TIMEOUT_MS` in Claude Code**

`CLAUDE_STREAM_IDLE_TIMEOUT_MS` sets one timeout for both of Claude Code's streaming watchdogs: the event-level watchdog (no response events parse) and the byte-level watchdog (no bytes arrive). Claude Code raises any value under 5 minutes to 5 minutes. For the byte-level watchdog, it caps the value at 30 minutes. On v2.1.328 or later, a value above 5 minutes also lengthens the body idle timeout, a separate timer that aborts when no bytes arrive, counting the wait for headers. That extension stops at 30 minutes.

```bash
# 10 minutes
export CLAUDE_STREAM_IDLE_TIMEOUT_MS=600000
```